**Q: I want to change a code review rule in the Go SDK repo. Can I just edit `REVIEW.md` wherever the rule is?**

Only in one place. `REVIEW.md` in anthropics/anthropic-sdk-go, the GitHub repository for the Anthropic SDK for Go, holds review instructions: lists of issues to report as "Important", alongside functional bugs, and lists of issues not to report. A generator writes all of the file except the part headed "This repository's own rules". That part holds the rules for reviewing the repository's hand-written code, so a rule about hand-written code goes there. A change anywhere else in `REVIEW.md` belongs in the generator.